A biology lecturer has watched chatbots muddle basic concepts in her subject, and she is skeptical that any model really grasps it. She asks whether researchers have given several models the same biological tasks and seen a difference.

The team behind Biomni, an AI agent for biomedical research built by Stanford researchers, did that while choosing a model. In Anthropic's case study, Huang of the Biomni team says, "When we tested identical tasks across different models, Claude showed superior understanding of biological concepts." Huang adds, "It clearly has extensive biological knowledge embedded in its training." This understanding of biology was the first of three factors behind the team's decision to build on Claude. The comparison is Huang's account of the team's testing, and no Claude version is given for it.